**Telling the Claude API which batch to retrieve**

To select a particular batch, put its ID at the end of the URL path. A string such as `msgbatch_013Zva2CMHLNnXjNJJKqJ2EF` identifies one Message Batch, and appending it to `/v1/messages/batches/` in a GET request retrieves that batch. Retrieve a Message Batch (beta reference) has no other path parameter. The name of this string parameter is `message_batch_id`.